**Q: We run Claude Code through Amazon Bedrock. Can we use the advisor tool, since Bedrock is AWS?**

No. The advisor tool, which lets Claude consult a second, typically stronger model mid-task, isn't available on Amazon Bedrock. It is also unavailable on Google Cloud's Agent Platform and Microsoft Foundry.

The names are easy to confuse, because a different AWS option does qualify. The advisor requires one of these:

- The Anthropic API
- Claude Platform on AWS, with Claude Code v2.1.300 or later
- Claude Models on Google Cloud (Anthropic managed), with Claude Code v2.1.300 or later

Even on those three, the advisor is deprecated and turns off in January 2027, and its availability may change.